A bioinformatics assistant has four sequence alignments going when the researcher says, "Stop the mouse sample." The app offers a `cancel_alignment` tool that takes a job ID, but `claude-opus-5-6` was only ever told "Started", so it has nothing to pass.

With async tools on the Claude Messages API, the running result (the first `tool_result`, with `status: "running"`) should include whatever identifies the work. Claude needs that ID for any other tool that accepts one:

```json
{ "type": "tool_result", "tool_use_id": "toolu_03", "status": "running", "content": "Job aln-204 is still running." }
```

When several calls run at once, repeat the ID in each late result, the `tool_result` sent afterward for the same call. This can help Claude tell which call an output belongs to:

```json
{ "type": "tool_result", "tool_use_id": "toolu_03", "content": "Job aln-204 finished: alignment saved." }
```